Agents that could take a long, multi-step task from beginning to end, neither halting partway nor producing work that had to be redone, were the result Jane Street saw after one model adoption. Anthropic's case study on the trading firm calls the improvement a step-change, coming after years of frustrating, inconsistent attempts. The model that Jane Street had adopted was Claude 3.7 Sonnet.